**C# and PHP services, both using Claude's Resumable Messages. Which property tells me there's nothing to resume with?**

Look at the stop details after a `max_tokens`, `server_timeout` or `pause_turn` stop. When Resumable Messages (beta) returns no resumption token for the stop, the `resumption` field inside `stop_details` has the type `unavailable`. The relevant part of the response looks like this:

```json
{
  "stop_details": {
    "resumption": { "type": "unavailable" }
  }
}
```

Names differ by SDK language. In C#, the object is `StopDetails` and the field is `Resumption`, and Go uses those same two names. In PHP the object is `stopDetails`, as it is in Java. Branch on that type before trying to build a resuming request.